**Having Claude work through a problem before answering**

Some tasks call for Claude to reason methodically or weigh several perspectives before it settles on a final answer. For these, the prompt can spell out what to do in sequence so that the work does not jump straight to the end product. A story prompt, for example, can ask for brainstorming and an outline first. Claude Academy's Building with the Claude API course names this technique process steps.